The SDK client's retry count for failed requests defaults to 2. An async tool loop on the Claude Messages API, which runs slow tools in the background, benefits from a higher number so that a short API overload doesn't end the loop while a call is running. Anthropic's Python example allows up to 10 retries:

```python
import anthropic

client = anthropic.Anthropic(max_retries=10)
```